**Which headers to send when streaming a thread**

Ingrid, a platform engineer, is writing a small shared HTTP wrapper so that several teams can follow agent threads on Amazon Bedrock. She needs to decide which Anthropic headers it should set for Claude Managed Agents (beta).

The Stream Session Thread Events endpoint (`GET /anthropic/v1/sessions/{session_id}/threads/{thread_id}/stream`) accepts two optional headers. `anthropic-version` is a string, and `anthropic-beta` is an array of `AnthropicBeta` values. Anthropic's example request for this endpoint sends both:

```text
anthropic-version: 2026-10-21
anthropic-beta: managed-agents-2026-04-01
```

Ingrid makes these the wrapper's defaults. They are separate from authentication: the example request is signed with AWS SigV4 using an access key and secret key, and it passes the session token in an `x-amz-security-token` header.